The load balancer at a ticketing company tidies URLs by redirecting `/claude-check` to `/claude-check/`. A developer is about to host a service there that approves or blocks employees' Claude requests, and he also wonders which route name Anthropic expects.

No particular name is expected. With Inference hooks (available only to Claude Enterprise organizations), Anthropic sends an HTTPS `POST` to the URL that the administrator configures, taken as a whole. Nothing is appended to it, so `/claude-check/` is as valid as any other path he picks.

The redirect is what needs attention. The configured URL has to be the final destination, and the server must respond without redirects. He should give the administrator the exact address that his handler serves, here the form with the trailing slash, or turn off the redirect rule for that route.